**QuickBooks in Claude and the General Ledger**

A general ledger is the master record of a business's transactions. Before December 8, 2026, Claude already had a QuickBooks connector, which covers reports, invoicing, and payroll lookups. On that date Anthropic launched the QuickBooks in Claude plugin, which adds read and write access to the general ledger itself.

The plugin was one of two that Anthropic released that day. Both were built in partnership with Intuit and are aimed at small business owners and the accountants who serve them. QuickBooks in Claude is the one for business owners, and the second, Intuit Accountant Suite, launched in beta for accountants.

Anthropic described the launch as a first for Intuit: according to Anthropic, Intuit had never before made it possible for its customers to work directly in their general ledger through an AI partner.

With the QuickBooks in Claude plugin, a business owner can ask Claude to do four kinds of bookkeeping work:

1. Categorize transactions.
2. Reconcile accounts, which means matching the books to bank activity.
3. Manage bills.
4. Draft reminders for overdue invoices.

Write access comes with a review step. Claude does the work, and the owner reviews and approves changes before they are saved.